**Plan mode output locations in the Claude Agent SDK**

Plan mode (`permission_mode="plan"`) makes a Claude Agent SDK agent write a plan without executing it, but the plan does not always arrive the same way. In the Claude Cookbook's Python chief of staff agent, configured with `claude-opus-5-5`, three routes are accounted for: direct text, the Write tool, and Claude's internal plan directory, which the helper code reads at `~/.claude/plans`. Code that captures plans should therefore extract from multiple sources.